Claude 3 Haiku is the model that Anthropic's Prompt Engineering Interactive Tutorial, in the anthropics/courses GitHub repository, was written to use. The tutorial's README called it Anthropic's "smallest, fastest, and cheapest model." The same note named two other models, Claude 3 Sonnet and Claude 3 Opus, and described both as more intelligent than Haiku, with Opus being the most intelligent.